**Q: I've worked with Zoom's API for a while and I'm fairly sure every webinar scope has a `:master` version. So `webinar:read:past_qa:master` should exist, right?**

Not according to the granular-scopes reference in the Zoom plugin from Anthropic's knowledge-work-plugins repository. Most webinar endpoints do list a base scope plus `:admin` and `:master` variants, but some stop at `:admin`. Three of them are:

- List Q&As of a past webinar: `webinar:read:past_qa`, `webinar:read:past_qa:admin`
- List webinar participants: `webinar:read:list_past_participants`, `webinar:read:list_past_participants:admin`
- Delete a live webinar message: `webinar:delete:live_webinar_chat_message`, `webinar:delete:live_webinar_chat_message:admin`

None of those rows shows a `:master` scope, so `webinar:read:past_qa:master` does not appear in the reference.